**We're comparing the direct Claude API, Claude Platform on AWS, and the Anthropic-managed Google Cloud option. Is HIPAA coverage identical across the three?**

HIPAA readiness, Anthropic's arrangement for organizations that handle protected health information (PHI), is available on all three, but it is scoped by feature. On the Claude API (`api.anthropic.com`), it covers the features listed as eligible in the feature eligibility table. On Claude Platform on AWS and on Claude Models on Google Cloud (Anthropic managed), it covers the eligible features that the platform in question supports, so check both eligibility and platform support.

Watch the similar names. Amazon Bedrock and Claude Models on Google Cloud (Google managed) are partner-operated and are not covered by Anthropic's HIPAA readiness; their own compliance documentation applies.